**Suspended customer organizations**

A suspension of a customer's Claude organization makes that customer's token refreshes fail with `invalid_grant` in Linked billing (Claude Platform OAuth, beta). Stop refreshing, but keep the refresh token and don't unlink the customer, because the token works again after the suspension ends. The response from `auth.claude.com` doesn't state the reason, so ask Anthropic support, or your Anthropic account team if you have one, to find out.